AI agents that need official data providers, the live web and Firecrawl's own indexes can reach all three through one API, which is what the Alexandria library offers. Alexandria comes from Firecrawl, a North American software startup. More than 1.5 million users rely on the company to bring live web information into the AI tools they already use, and Replit, Zapier and Retell are among its customers, as Anthropic's case study reports.